Noor labels agent sessions for a property management company with small tags such as building and priority. Each time one tag changes, her script reads all the tags, edits one and sends the whole set back.

That round trip is unnecessary. In Claude Managed Agents (beta), the `metadata` parameter of Update Session (`POST /v1/sessions/{session_id}`) is a patch rather than a full replacement. Setting a key to a string upserts it, meaning the key is added or its value overwritten. Setting a key to null deletes it, and omitting the `metadata` field preserves the existing metadata.

```json
{
  "metadata": {
    "priority": "high",
    "draft": null
  }
}
```

This body sets `priority` and deletes `draft`. The same endpoint treats `agent.tools` and `agent.mcp_servers` differently: those arrays are full replacements.